**`custom_id` in the Claude Message Batches API**

`custom_id` is the caller-chosen identifier attached to each request in a message batch, and it appears again on that request's result line. It is how results are matched to requests, since the Message Batches API delivers results in any order. In the Claude API Rust SDK it is set on the request builder and read from each line.

```rust
let request = BatchCreateRequest::builder().custom_id("request-1").params(params).build();

// For each line in the results stream:
let id = line.custom_id;
```